**In the TypeScript MCP server for Claude Managed Agents, I figured the scope on each tool was only a label for organizing them. Does it actually do anything?**

It has real effects. In the MCP server (TypeScript) × Claude Managed Agents quickstart in anthropics/claude-quickstarts, every tool registered in `src/tools.ts` carries a scope of `"agent"`, `"session"` or `"listing"`, and that scope is what runs the `ALLOWED_AGENT_IDS` check. The scope is also validated against the tool's zod schema: if the two don't match, registration throws an error. A mismatched scope therefore surfaces when the tool is registered.